**Which Claude Enterprise seat bills usage at API sticker price?**

An organization on Claude Enterprise that has been dividing its users between Standard and Premium seats will no longer have two types to choose from, because Anthropic is phasing both out. One replacement covers everyone, and what its holders consume is charged at API sticker price. That replacement carries the plan's own name: it is called the Claude Enterprise seat.